For a Claude-powered board-game rules explainer, a team splits the tuning work in two. One process runs the eval. A second, long-lived session reads the failures and suggests each edit. When that second session dies, the scores are all on disk, but the reasoning behind ten rounds of edits is gone.

In eval hill-climbing (improving a Claude app round by round against a fixed eval), that second role is the proposer/analyzer. When it runs as its own long-lived session, its working artifacts belong under the flow directory, where the loop's other state is kept. Those artifacts are:

- the traces it was handed
- the scores it was handed
- its rationale for each change

With these saved next to `_state.json` and the `vN/` round directories, an interrupted loop can reconstruct the proposer as well as the scores.